Access for Claude to a complete identity and fraud stack, reached over natural language, is what one Claude marketplace listing says its Model Context Protocol (MCP) server provides. The tagline on that listing reads "Verify identities, screen for fraud, and monitor transactions in natural language." The plugin that carries this description is called Didit, and the server is the Didit MCP server.